**I've built checkers before, and asking a model "is this correct?" was my whole prompt. Does math-olympiad do the same thing?**

No. The math-olympiad plugin in Anthropic's `claude-plugins-official` marketplace uses what its README calls pattern-armed adversarial checks, which replace the generic "is this correct?" with targeted challenges. The README gives two examples. One is "does this accidentally prove RH?", which tests whether the argument establishes far more than it should. The other is "extract the general lemma, find a 2×2 counterexample", which has the verifier pull out the general claim a proof relies on and try to break it with a small case. Both direct the verifier to hunt for a specific kind of failure.